An author with a finished Model Context Protocol (MCP) proposal wants it reviewed for the March 2027 release, but he cannot work out the deadlines or which meetings could take it.

The transition rules of SEP-3398, an MCP process proposal accepted 2026-10-14, say where those come from. Within two weeks of adoption, the Core Maintainers select the first primary and secondary release managers. Those managers publish the transition calendar, the review meetings, and the exact freeze, beta, and release deadlines. The first review window opens when the process becomes operational and closes at the calculated soft freeze of the March release, the point 2.5 months before release by which included SEPs must be Final and merged. A meeting is scheduled only if it leaves room for the full agenda lead time and the full voting period.